Accept edits mode is a permission mode that Claude Code may offer to switch you to when auto mode can't check actions behind a gateway and keeps asking for approval. Be aware that accept edits mode has no safety check. Pressing **Enter** at the classifier charge notice, the one that says "this session isn't eligible," doesn't make those approval prompts stop either.